**A mod's new style hasn't appeared yet: look for an unanswered prompt**

If a Claude Code mod has just changed how messages look in the Claude Desktop app's Code tab and nothing has changed on screen, see whether Claude is waiting on you. A permission request or a question from Claude holds back the new look for as long as it's displayed. Respond to it, and the style passed in the mod's `$.theme.set` call takes effect. This waiting behavior is one of several causes of a missing message style, and it's known as the open prompt case.